Home price, down payment and location are the three inputs a borrower can supply to get Canadian mortgage rates fitted to their own situation. Ratehub's claim is that results customized on these details are personalized rates the borrower can really qualify for. This customization is a feature of Ratehub Mortgage, a rate comparison plugin listed in the Claude marketplace.